Two days before her first budget review, a newly promoted warehouse supervisor realizes she has never read a variance report. She needs training on this one topic now, during the workday, and cannot wait for a scheduled class.

Employees are the audience for Udemy Business MCP, the product behind the Udemy Business plugin in the Claude marketplace. According to Udemy, employees "discover and access expertly curated courses via personalized search and recommendations." Udemy names two routes to a course there: search and recommendations.

Udemy says this "enables just-in-time learning in the flow of work," which describes the supervisor's case of learning something when the job calls for it. The company adds that this comes "with enterprise-grade security and scalability." Each of these is Udemy's own claim. The supervisor can add the plugin by choosing "Add to Claude" on its marketplace page.